**I keep pasting the same workflow prompt into Claude Code, and I want it to run right in the conversation I'm having. Should I turn it into a custom subagent?**

Consider a Skill for this one. In Claude Code, Skills suit reusable prompts or workflows that should run in the main conversation context. A subagent does its work in an isolated context of its own and returns a summary, which isn't what you described.

The deciding question is where the work should happen. If the reusable prompt belongs inside the main conversation, look at Skills. If the work is self-contained and its output would clutter your main context, a subagent fits.